None of the ready-made options fit a media company whose agent must check article layouts in the company's own browser setup. The team has decided to write the piece that operates the browser, and it wants working code to read first.

For the browser toolset in the Anthropic Python and TypeScript SDKs (beta), that piece is called a driver. The claude-quickstarts repository contains an example browser driver in its `browser-toolset` directory, at `https://github.com/anthropics/claude-quickstarts/tree/main/browser-toolset`. It comes in both Python and TypeScript, and it controls Chromium through the Chrome DevTools Protocol (CDP).

The example is not production code. The team can study it to see how a driver is put together, and should treat its own production driver as separate work. Writing a driver is an advanced case, and a library such as Playwright is one way to build it.